**How to make a command guard fail closed in a Claude Code mod**

By default, a mod's guard lets commands through when it breaks. If a hook with no error handler throws, times out, or returns a wrongly shaped result before it calls `next` (the function that passes the event down the chain), Claude Code skips it and runs the next handler. If it fails after `next` resolved, that result is kept and nothing is repeated. To refuse the command when the guard breaks early, add an error handler.

1. Register the guard with `on`, which returns a registration.
2. Call `.catch` on the registration. The handler covers that one hook.
3. Test `next.called`, which reports whether the guard had already called `next` when it failed.
4. If it hadn't, return a `deny`. `next.error.kind` holds the reason the handler was asked, such as `'throw'` or `'timeout'`.

In this JavaScript, `guard` stands for your own hook function:

```javascript
on('tool.call', { tool: ['Bash', 'Monitor'] }, guard).catch(async ($, e, next) => {
  if (next.called) return next(e)
  return { deny: 'The command guard failed, so this command was not run: ' + next.error.kind }
})
```

When `guard` throws or times out on a Bash or Monitor call, the handler receives the same event. After an early failure the command doesn't run, and Claude reads the `deny` text, which ends with the kind. After a late failure the handler's `next(e)` resolves to the result that `guard`'s call already produced, the command isn't run again, and Claude reads that result.

Keep the handler quick, because its own time limit is shorter. Should it throw or time out, the hook is skipped as though it had no handler, and a command that `guard` hadn't passed to `next` goes ahead as it would without the mod.